**How to Assemble a Request to the Anthropic API and Read the Reply**

These steps run on your server, which holds the secret API key. They do not belong in client-side code.

1. **Choose how to connect.** Use an official Anthropic SDK, available for Python, TypeScript, JavaScript, Go, and Ruby, or send plain HTTP requests. Both routes reach the same Anthropic API.

2. **Wrap the input text.** Take what the person typed, such as "What is quantum computing?", and place it inside a "user" message. Then place that message in a list of messages. The input travels in a list even when there is only one message.

3. **Supply the four essential fields.** Each request must include all of them:

| Field | Purpose |
|---|---|
| API key | Identifies your request to Anthropic |
| Model | Names the model to use, like `claude-haiku-4-5` |
| Messages | The list containing the user's input text |
| Max tokens | Limits how many tokens Claude can generate |

   Tokens are the small chunks of text that Claude works with.

4. **Send the request and wait for generation to complete.** The API then returns a structured response.

5. **Read the three parts of the response.** The message is the generated text, delivered in an "assistant" message. Usage is the count of input tokens and output tokens. The stop reason says why generation ended.

6. **Pass the text on.** Forward the generated text from the "assistant" message to your client application so that it appears on screen.